**Troubleshooting: Managed Agents Memory Store Calls**

These entries cover common failures with memory stores, the public beta feature of Claude Managed Agents that keeps small text documents ("memories") available across sessions.

*Symptom: a memory store request returns 400.*
Inspect the beta headers. If the request sends `agent-memory-2026-07-22` and `managed-agents-2026-04-01` together, that pairing causes the error. Remove `managed-agents-2026-04-01` from the memory store call. The Python SDK already adds `agent-memory-2026-07-22` to anything under `client.beta.memory_stores.*`. Don't strip the other header from everything, though: attaching a store to a session counts as a session call and continues to use `managed-agents-2026-04-01`.

*Symptom: the Python client has no `client.beta.memory_stores`.*
The installed SDK needs an upgrade. Move to the latest release.

*Symptom: a running session still has its store, but new memory writes are rejected.*
Check whether the store was archived. Archiving leaves existing session attachments in place, yet the store refuses new memory writes from that point. An archived store also can't be attached to a new session, and the store itself can't be updated. You can look it up with `retrieve`, or call `list` with the `include_archived` filter.

*Follow-up: can the archive be reversed?*
No unarchive operation exists. The contents aren't lost, however. The API still lets you read the memories in an archived store, delete them, redact their past versions (the immutable snapshots taken at each change), and delete the store altogether.